# Worked example: an Okta organization deploys Claude Desktop on 3P

An administrator is rolling out Claude Desktop on 3P with Google Cloud's Agent Platform (formerly Vertex AI). Employees sign in with Okta and have no Google accounts. She picks in-app Workforce Identity sign-in, which asks nothing of individual devices and requires no Google identity, helper script or `gcloud` CLI from users.

**Google Cloud.** She creates a workforce pool, adds an OIDC provider pointing at Okta, and grants the pool's principals the **Vertex AI User** role on the project.

**Okta.** She registers a native OAuth client for the app. Because Claude Desktop sends no client secret in this flow, she makes the client public (no client authentication) and requires PKCE. By default the redirect goes to `http://127.0.0.1:<port>/callback` with a port that the operating system chooses at every sign-in. Okta requires an exact registered redirect URI, so she settles on port 53180 and registers `http://127.0.0.1:53180/callback`.

**Managed configuration.** She sets two keys. `inferenceVertexWorkforceOidc` holds the OIDC client she registered in Okta, with its `redirectPort` field set to the same fixed port. `inferenceVertexWorkforceAudience` holds the audience of the pool's provider, with her own names in place of `POOL` and `PROVIDER`:

```
//iam.googleapis.com/locations/global/workforcePools/POOL/providers/PROVIDER
```

A test user launches the app for the first time and sees the **Sign in with Google Cloud** page.

**Terminal users.** She manages this configuration from the Enterprise Admin Console, and her developers sign in to the organization from Claude Code in the terminal. With both conditions true, she adds a second redirect URI for the terminal before they use Claude Code 2.1.345 or later. Had `inferenceVertexWorkforceAuthFlow` been `broker`, an option for Microsoft Entra ID, developers would keep their own Google Cloud credentials in the terminal, and the second URI would matter only if browser sign-in were allowed.